The web fetch tool on Claude Platform currently does not support websites that are dynamically rendered with JavaScript. For pages that need a real browser, whether for JavaScript rendering, clicking or filling forms, the alternative to consider is the browser use tool. It is a client tool: the application drives the browser and returns page text or screenshots to Claude as tool results.